**Q: I built a `ThinkingConfigEnabled` and `config.budget_tokens` throws `AttributeError`. It's a dataclass like the permission types, isn't it?**

It isn't. In the Python Agent SDK, types such as `PermissionUpdate` are dataclasses, but the `ThinkingConfig` classes (`ThinkingConfigAdaptive`, `ThinkingConfigEnabled` and `ThinkingConfigDisabled`) are `TypedDict`s. They are plain dicts at runtime, even when you call the class like a constructor, so attribute access fails. Read the fields by key instead:

```python
from claude_agent_sdk import ThinkingConfigEnabled

config = ThinkingConfigEnabled(type="enabled", budget_tokens=20000)
print(config["budget_tokens"])  # 20000
# config.budget_tokens would raise AttributeError
```

Writing the config as a dict literal, such as `{"type": "enabled", "budget_tokens": 20000}`, gives you a `dict` too, and that form is the recommended one.